Check memory, save a note, then answer: Claude Sonnet 4.6 followed that order when the Claude Cookbook memory notebook asked it to review a multi-threaded web scraper in Session 1. The model looked for earlier notes and found an empty directory, wrote a new file, and only afterwards delivered the review, which identified a race condition. Both steps went through Claude's file-based memory tool. The check was the `view /memories` command, and the note came from the `create` command, which produced `/memories/review.md`.